**The two forms of message `content`**

In the Claude Messages API, the `content` field of an input message takes either a single string or an array of content blocks, where each block has a specific `type`. The string form is shorthand for an array holding one block of type `"text"`. These two messages are therefore equivalent:

```json
{"role": "user", "content": "Hello, Claude"}
```

```json
{"role": "user", "content": [{"type": "text", "text": "Hello, Claude"}]}
```